`retrieve()` on `client.beta.organization`, the Python SDK's organization info call in the Claude Admin API, has a different name in the Go SDK: `Get`. List arguments change form as well, from Python keywords to typed params.

| Python | Go |
| --- | --- |
| `client.beta.organization.retrieve()` | `client.Beta.Organization.Get(ctx)` |
| `limit=10` on `users.list` | `anthropic.BetaOrganizationUserListParams{Limit: anthropic.Int(10)}` |

Other Go param types follow the naming pattern of `anthropic.BetaOrganizationUserListParams`.